Agent Skills are compared by Anthropic to custom onboarding materials. A skill is a folder of instructions, scripts, and resources that Claude can load when needed, and in Anthropic's analogy it lets users package their expertise. The result, as Anthropic puts it to users, is "making Claude a specialist on what matters most to you."